Features that have not yet joined the standard Claude API, whether experimental features or new model capabilities, can still be tried early. The mechanism that grants this access is the beta header. Advisory token budgets for agentic loops are one such feature, offered in beta on select models through the Messages API, and a request that uses these task budgets must include the beta header `task-budgets-2026-03-13`.